The per-group `allowFrom` array appears inside a group chat entry of `access.json`, the config file of the iMessage plugin for Claude Code. It restricts which senders in that group can trigger the assistant. Left empty, it lets any member do so, although `requireMention` still applies: when that flag is `true`, the message must also match a regex in `mentionPatterns`.

```jsonc
"iMessage;+;chat123456789012345678": {
  "requireMention": true,
  "allowFrom": []
}
```